Edits to the sandbox values file, `cma-values.yaml`, are followed by a Helm step when self-hosted Claude Managed Agents moves to `runc`, the standard container runtime. Change to the top directory of the archive that matches your server's release. For a first install, run:

```bash
helm install cma kubernetes/chart --namespace cma -f cma-values.yaml --wait
```

An existing install uses `helm upgrade` with identical arguments. On Amazon EKS that upgrade deletes the `gvisor` class, so hold off while you still need sessions that use it. Either form acts on the sandbox chart, release `cma` from `kubernetes/chart`.